Someone reading prediction market data in Claude may want to know about the venue itself as well as its markets: its jurisdiction, its quality grade and how it is classified. Those three details, together with a Lukka VASP identifier, come with each venue in Lukka Prediction Markets Data MCP, the connector from digital-asset data company Lukka.